`webhook.ts` is a TypeScript script that runs on Bun and implements a two-way Claude Code channel. A channel is an MCP server that pushes outside events into a Claude Code session, and a two-way channel also lets Claude send messages back. The script opens with a Bun shebang and pulls four names from three paths of the `@modelcontextprotocol/sdk` package:

```ts
#!/usr/bin/env bun
import { Server } from '@modelcontextprotocol/sdk/server/index.js'
import { StdioServerTransport } from '@modelcontextprotocol/sdk/server/stdio.js'
import { ListToolsRequestSchema, CallToolRequestSchema } from '@modelcontextprotocol/sdk/types.js'
```

Channels are in research preview, and Team and Enterprise organizations must explicitly enable them.